**A result produced without the intended MCP server**

An agent built on the Claude Agent SDK can return an answer even though its Model Context Protocol (MCP) server, the intended provider of external tools, was unavailable. The reason is that Claude is able to fall back to built-in tools in that situation. A returned result therefore doesn't show that the server was used. Check the server's status, and investigate the error before relying on the output if the status is `needs-auth` or `failed`.